Suppose the default key on a Google Cloud Storage bucket was swapped after you activated the bucket as customer-owned storage for Enterprise Frontier Safeguards (beta, Claude Platform). The next attempt to attach it to a workspace through the Admin API comes back with status 400. To recognize this cause, look in `error.details.failed_checks` for a check named `encryption`; the accompanying value of `error.details.error_code` is `storage_verification_failed`.